# Month End Closer: An Overview

Month End Closer is a plugin in the Claude marketplace on claude.com, where its listing sums it up as "Accruals, roll-forwards, variance commentary". Those three items are parts of a month-end close, the work of finalizing an entity's books for a period.

## Contents of the plugin

Five skills come with Month End Closer: `accrual-schedule`, `audit-xls`, `roll-forward`, `variance-commentary` and `xlsx-author`. Alongside them is a component named `month-end-closer`, which runs the close itself. For a given entity, `month-end-closer` covers the accruals, the roll-forwards and the variance commentary, and it stages the close package for sign-off by the controller. Its intended use is period-end close, and daily reconciliation is outside its purpose.

## Where the controller comes in

The controller's review appears at two levels of the plugin. At the level of the whole close, the package is staged for controller sign-off. At the level of a single entry, the same pattern shows up in `accrual-schedule`, the skill that builds the period-end accrual schedule. An accrual records an expense or revenue in the period it belongs to, before the cash has moved. For each accrual, the skill does three things:

1. It computes the entry.
2. It cites the support for that entry.
3. It drafts the journal entry (JE).

That JE is a draft awaiting controller approval and is not a posting. The skill is meant for use during month-end close.